`limit` and `page` control pagination on the Claude API's beta Get Connector Usage endpoint (Claude Enterprise plan, `read:analytics` scope). `limit` is the number of results per page, from 1 to 1000, with a default of 100. `page` is an opaque cursor copied from the `next_page` field of a previous response. In the example, `{next_page}` stands for that returned value.

```
GET /v1/organizations/analytics/connectors?date=2026-03-02&limit=500&page={next_page}
```